**How many vault credentials come back per page**

Twenty is the most credentials that one page holds by default when a vault's credentials are listed through the Claude API's beta List Credentials endpoint. A caller who wants larger pages can raise that number as far as 100, and no further. The page size is chosen with the optional query parameter `limit`, added to the request URL. This request asks for the largest allowed page:

```
GET /v1/vaults/{vault_id}/credentials?limit=100
```